A backend engineer at a pet-insurance startup wants an isolated area for a new claims-email drafter, with two colleagues able to work in it. All three have the organization developer role on Claude Platform, and the engineer planned to set everything up before lunch without involving anyone else.

The plan needs an admin at two points. A workspace, which separates a project's API usage inside an organization, can be created only by an organization admin. Organization users and organization developers also don't get into a workspace on their own, since an admin must add them.

One message to an organization admin can cover both: the name for the new workspace, the three people to add, and the workspace role for each, such as Workspace Developer. The admin creates it on the Claude Console's Workspaces page and adds people on the Members page.